Lena's recipe-collecting agent asks to open `example.com` and her browser backend errors because there is no `https://`. Later it asks for `back`, and her code tries to load a site with that name.

In the Anthropic TypeScript SDK's beta browser toolset (`browser_toolset_20260801`), the driver's `navigate` member receives `input.url` exactly as the model wrote it. The value may also be one of the words `back`, `forward` or `reload`, which Lena handles as history and refresh commands.

For real addresses, her driver should read them the same way her `urlPolicy` does; that is the option that checks the address of each `navigate` before it reaches the driver. She adds `https://` when the address has no scheme, and refuses every other scheme she doesn't mean to open, such as `javascript:`, `view-source:`, `data:` and `file:`.